Audio received over Zoom RTMS can arrive as one mixed stream or as separate per-participant streams. A missing userId in the audio metadata is listed as a common issue in the RTMS SDK quickstart of the partner-built Zoom plugin (anthropics/knowledge-work-plugins). For the mixed stream, its advice is to work out who is talking from the active-speaker notification, which in the `@zoom/rtms` SDK is registered with `client.onActiveSpeakerEvent`.

```javascript
client.onActiveSpeakerEvent((timestamp, userId, userName) => {
  console.log(`Active speaker: ${userName}`);
});
```